**Threat model: whose token could satisfy your Claude API federation rule?**

With Workload Identity Federation, an *issuer* signs identity tokens and a *rule* decides which tokens may act as a service account. When you write rules with Anthropic's Terraform provider, consider these unwanted callers.

**Another customer of the same CI service.** A hosted CI service's issuer can sign tokens for many customers. A rule that fails to name your own organization, project, or repository on that platform would accept all of them. The API rejects such rules on certain shared issuers, GitHub Actions and GitLab.com among them, but for other issuers you cannot depend on that check.

**Someone who takes over an old name.** After a rename or deletion, a name can be reused. Match `claims` that carry IDs where you can, and describe the workload fully: repository, owner, branch or environment, and the event that started the run. On GitHub Actions, the `repository_id` claim identifies your repository:

```hcl
match = {
  claims = {
    repository_id       = var.github_repository_id
    repository_owner_id = var.github_repository_owner_id
    ref                 = "refs/heads/main"
    event_name          = "push"
  }
}
```

**A neighboring branch or project.** If your issuer always formats the subject the same way, use a `subject_prefix` that names your organization or project along with the branch or environment. Only a trailing `*` makes it a partial match; without one, it has to equal the whole subject. GitHub Actions writes subjects in more than one format, which is why the rule above relies on claims.

**Signing keys that stay in place too long.** Keys written inline in the issuer's `jwks` attribute rotate only when you edit the configuration. Let the issuer find its keys through OIDC discovery.

Separately, set `audience` only when your workloads mint tokens with a custom audience.